**Compared: `withOptions()`, `async()` and a new client in the Anthropic Java SDK**

An application that already holds an `AnthropicClient` sometimes needs it to behave differently. Three moves look similar and solve different problems.

**`withOptions()` changes settings for a while.** It is available on any client or service and returns a variant that reuses the existing connection and thread pools. The object it was called on keeps its configuration.

```java
AnthropicClient clientWithOptions = client.withOptions(optionsBuilder -> {
    optionsBuilder.baseUrl("https://example.com");
    optionsBuilder.maxRetries(42);
});
```

**`async()` changes how a call executes.** The default client is synchronous. Placing `async()` in the call chain, where `params` is a `MessageCreateParams`, yields a future in place of a finished `Message`:

```java
CompletableFuture<Message> message = client.async().messages().create(params);
```

On Java 9 or later, canceling this future aborts the HTTP request as well and stops any retries.

**Building another client adds resources.** Each client brings a connection pool and thread pools of its own. These work more efficiently when requests share them, so one application should have one client. A second client is therefore the wrong answer both to a temporary base URL and to a need for futures.

One choice remains, and it is made when the single client is created. An application that is asynchronous throughout can start with the asynchronous type:

```java
AnthropicClientAsync client = AnthropicOkHttpClientAsync.fromEnv();
CompletableFuture<Message> message = client.messages().create(params);
```

No `async()` appears there, because most methods of `AnthropicClientAsync` already return `CompletableFuture`s. Its options match those of the synchronous client, so nothing in the configuration is lost by picking it.